`cargo new mcp-client-rust` is the command that starts the project in the Rust version of the Model Context Protocol (MCP) client tutorial, docs version 2026-07-28. After moving into the new directory, the developer replaces the contents of `Cargo.toml`, whose package table selects the 2024 edition of Rust. All of the client code then goes into `src/main.rs`, replacing what is there.

```bash
cargo new mcp-client-rust
cd mcp-client-rust
```

```toml
[package]
name = "mcp-client-rust"
version = "0.1.0"
edition = "2024"
```